# How to run a human review of Agent Skill eval outputs

Automated grading of an Agent Skill has a fixed blind spot. Assertions (pass/fail statements about an output) and the analysis of their patterns cover only what someone thought to write a check for. A person looking at the results can spot issues nobody anticipated, outputs that are technically correct yet miss the point, and problems that are hard to phrase as a pass/fail check.

**Step 1: Look at outputs and grades together.** Go through each test case with the actual output open next to its grades.

**Step 2: Write one comment per test case.** Name the defect so that someone can act on it. "The chart is missing axis labels" tells the author what to change, while "looks bad" does not.

**Step 3: Save the comments in the eval workspace.** One option is a `feedback.json` placed alongside the eval directories, mapping each eval name to its comment:

```json
{
  "eval-top-months-chart": "The chart is missing axis labels and the months are in alphabetical order instead of chronological.",
  "eval-clean-missing-emails": ""
}
```

The empty string carries meaning. It records that the output of `eval-clean-missing-emails` looked fine and that the test case passed review.

**Step 4: Aim the next revision at the complaints.** Test cases with specific comments, such as `eval-top-months-chart` above, are where improvement effort should go.

**Step 5: Decide whether another round is needed.** Feedback that stays empty round after round is one reason to stop iterating. The other two are that you are satisfied with the results, or that new iterations no longer bring meaningful improvement.